**Site approval for a configured preview address**

Site approval and organization policies on external sites cover addresses written into the preview configuration, not just new sites that Claude opens during a session in the Claude Desktop Code tab. Any address that isn't a localhost one (`localhost`, `*.localhost`, `127.0.0.1`, `::1`) needs the same approval a newly opened site would get, and policy restrictions remain in force. Paths are allowed in these external addresses. The setting in question is the `url` field of a server entry in `.claude/launch.json`.